**Q: I'm new to writing hooks for Claude Code plugins and I learn best by reading real code. Does Anthropic's plugin-dev toolkit include any sample scripts I could look at?**

A: It does. The hook-development skill in plugin-dev, part of Anthropic's claude-plugins-official repository, keeps three working examples in its `examples/` directory. Hooks are automation scripts that run in response to Claude Code events, and each example covers a different job:

- `validate-write.sh` is an example of validating file writes.
- `validate-bash.sh` is an example of validating Bash commands.
- `load-context.sh` is an example of loading context on SessionStart, the event that fires when a session begins.

Two of the three are about validation, and the third is about giving a new session its context.